Detecting that the Activity Feed now serves an event differently requires knowing how it looked before. On any repeat read, three things count as violations: a changed index, changed leaf bytes, or an index that has disappeared. Events outside a run's recent window escape this comparison unless the stored copies are put through verification once more. For that reason, a verifier of Anthropic's beta Access Transparency transparency log (Compliance API) keeps a record of every event it verified, alongside the checkpoint.